Dmitri logs how every agent session at his game studio begins. Designers sometimes pick up an old conversation, and sometimes branch a new one off it to try another idea, but his logs used to record both cases the same way.

He collects this through a SessionStart hook, a callback that runs when a session begins, in the Claude Agent SDK for TypeScript. In version 0.3.214, SessionStart hooks began reporting source `"fork"` instead of `"resume"` when the session begins as a fork. After upgrading, Dmitri can count branches by checking for the source `"fork"`. He also has to review any hook logic that runs only on `"resume"`: if that logic was meant to cover forked sessions too, it needs a `"fork"` case, because forks no longer arrive as `"resume"`.